**Q: How do I change how hard Claude Code thinks? What are the options?**

Run the `/effort` command in your Claude Code session and pick an effort level:

```
/effort
```

There are six levels to choose from:

- **low** uses fewer tokens and is faster.
- **medium** is the next listed level.
- **high** uses more tokens and gives more intelligence.
- **xhigh** reasons more deeply than high without the full token cost of max.
- **max** lets Claude reason for as long as it needs, and it burns through usage limits faster.
- **auto** lets Claude choose the level per request.

If you would rather not decide each time, auto hands that choice to Claude.